Which option should change when a streamed Claude API response begins, goes quiet, and fails 5 minutes later? In the Anthropic C# SDK, that failure comes from the default limit on how long a started stream can go without data. The request timeout is a different setting, named `Timeout`. The idle limit is named `StreamIdleTimeout`, and it can be set on the client or in `WithOptions`. Assigning `Timeout.InfiniteTimeSpan` to it removes the limit:

```csharp
using System.Threading;
using Anthropic;

AnthropicClient client = new() { StreamIdleTimeout = Timeout.InfiniteTimeSpan };
```